**A teammate says that anyone who can sign in to our console can enable risk detection, on any version of self-hosted Claude Managed Agents. Is he right?**

He's wrong on both counts. Turning on risk detection requires the `admin` role in the console on your server, so being able to sign in isn't enough. It also requires a self-hosted Claude Managed Agents release that includes risk detection. If the release you're running doesn't include it, upgrade your server before you try.

There's a model requirement as well. Claude Haiku 5.5 has to be available at your inference provider, and the server's inference credential must be able to call `claude-haiku-5-5`.